A hobbyist was writing her own MCP server for a home-automation project. An MCP server is a program that connects to Claude through the open MCP standard. It kept failing under Claude Code, and she had too little detail to tell why, so she sprinkled print statements through her code and guessed.

MCP debug mode was meant for that moment. Claude Code 0.2.31, released on April 2, 2025, added it as a command-line flag that gave more information about MCP server errors. She could start Claude Code with the flag:

```
claude --mcp-debug
```

With the extra error information in front of her, she had something to work from besides guesses. The flag was specific to MCP server errors, and a separate `--debug` mode was introduced in version 0.2.117 on May 17, 2025.